If a user attempts an additional identity check and does not pass it, the Claude Compliance API activity feed records both what was tried and why it did not work. The cause appears in `reason` as `"challenge_rejected"`, `"verification_failed"` or `"unspecified"`. The attempted verification appears in `method` as `"webauthn"`, `"device_key"` or `"unspecified"`. In the data from `GET /v1/compliance/activities`, the type of this entry is `step_up_authentication_failed`.